`anthropic.TextBlock` and `anthropic.ToolUseBlock` can appear together in one Claude API response handled by the Anthropic Go SDK. The first carries prose and the second carries a request to run a tool. A type switch separates them for display:

```go
for _, block := range message.Content {
	switch block := block.AsAny().(type) {
	case anthropic.TextBlock:
		println(block.Text)
	case anthropic.ToolUseBlock:
		inputJSON, _ := json.Marshal(block.Input)
		println(block.Name + ": " + string(inputJSON))
	}
}
```

To run the tool, decode its arguments with `json.Unmarshal([]byte(variant.JSON.Input.Raw()), &input)`, where `variant` is the `anthropic.ToolUseBlock` and `input` is a struct.